August 2, 2026 is the date that divides Claude models into two groups for marking AI-generated content. AI systems launched before it fall under a transition period in the EU AI Act, and Anthropic is adding watermarks to output from Claude models released in that earlier group. A Claude model launched on that date or later supports machine-readable marking from day one: its generated text carries embedded watermarks, and its generated files include Content Credentials (C2PA) where supported.